**User profile and linked workspace: one customer only**

The user profile is what links an Enterprise Frontier Safeguards (EFS) workspace on Claude Platform to a platform's customer, and that link can be neither changed nor removed. Both the workspace and the profile are to serve that one customer and no other. If they are reused for a different customer, the newcomer's safety data is delivered to the bucket and key of the original customer.